A site reliability engineer is scripting runbook pages for Confluence. Each needs a contents list, a callout box, a Python snippet, a collapsible block and a checklist. In Confluence storage format, an XHTML markup, macros are written as `<ac:structured-macro ac:name="...">`. The confluence plugin's API reference in Anthropic's claude-tag-plugins repository shows these patterns:

```xml
<ac:structured-macro ac:name="toc"/>
<ac:structured-macro ac:name="info"><ac:rich-text-body><p>Heads up.</p></ac:rich-text-body></ac:structured-macro>
<ac:structured-macro ac:name="code">
  <ac:parameter ac:name="language">python</ac:parameter>
  <ac:plain-text-body><![CDATA[print("hi")]]></ac:plain-text-body>
</ac:structured-macro>
<ac:structured-macro ac:name="expand">
  <ac:parameter ac:name="title">Details</ac:parameter>
  <ac:rich-text-body><p>Hidden content.</p></ac:rich-text-body>
</ac:structured-macro>
<ac:task-list><ac:task><ac:task-status>incomplete</ac:task-status><ac:task-body>Do the thing</ac:task-body></ac:task></ac:task-list>
```

The `toc` macro is self-closing. Both `info` and `expand` hold content in `<ac:rich-text-body>`, and `expand` takes a `title` parameter. The `code` macro takes a `language` parameter and a CDATA `<ac:plain-text-body>`. Her checklist uses different elements: `<ac:task-list>` contains `<ac:task>` items, each with `<ac:task-status>` and `<ac:task-body>`.